`prompt-audit` and `cost-optimize` are two subcommands of the claude-api skill with different reach. `prompt-audit` examines the prompt surface alone, which means prompts, skills and tool descriptions. `cost-optimize` is the holistic cost pass over a Claude API project, taking in request shape, caching, loop structure, output, batching, effort and model. It runs the prompt audit as one sub-lever of input-token hygiene.